**Deciding whether Claude's legal summaries are ready for production**

A team that has written a Claude prompt for summarizing contracts still has to find out whether the output is good enough to ship. The way to do that is to define success criteria, build a strong empirical evaluation around them, and judge the summaries systematically using both quantitative and qualitative methods. Such an evaluation can compare output with reference summaries, score it against a rubric, or put it in front of legal experts. The metrics for these jobs are ROUGE, BLEU and contextual embedding similarity, then LLM-based grading, then human evaluation.